**My session has a `search_docs` tool. That's the Claude docs server, right?**

*I have several MCP servers connected, and one exposes `search_docs`. I assumed any tool with that name searches the Claude Platform documentation.*

The tool name alone doesn't tell you that. A tool belongs to the Claude Platform docs MCP server only if the name of the server that provides it contains `claude-platform`. Another MCP server can offer its own `search_docs`, and that tool is not the Claude Platform docs server's, even though the names match. Check the server name before relying on the results. If none of your connected servers has `claude-platform` in its name, treat the docs server as unavailable and read the platform.claude.com docs with a web fetch tool or `curl`.